A hospitality company wants its staff to query a room-booking system from claude.ai, and an engineer has pasted Anthropic's Docker Compose files onto a Linux VM. Her security team asks whether those files count as an approved production configuration.

They are a starting point. MCP tunnels in Claude Enterprise let an organization deploy a tunnel stack in its own network and add its MCP servers as connectors. The `.env` file, the `docker-compose.yaml` file and the directory layout that Anthropic gives for Docker Compose make up a reference deployment. The engineer who deploys it is responsible for adapting it to her organization's security requirements. She should therefore review the files against her company's own rules and change what those rules require. The reference already includes hardening such as `read_only: true` and `cap_drop: ALL`, and the duty to adapt it still rests with her.